Sofia's setup script prepares a scratch copy of her repository with `git clone --local`. The script works elsewhere on her machine but fails in the folder she connected to a Cowork session.

The cause is hard links, which are extra names for the same file on disk. They can't be made in a folder connected to a Cowork session. Three commands fail there for that reason: `ln` without `-s`, `cp -l`, and `git clone --local`.

Sofia copies files in place of linking them, and clones without `--local`:

```bash
cp data.csv data-copy.csv
git clone ../app scratch
```